`CMA_with_mongodb_atlas.ipynb` is a notebook in the Claude Cookbooks that serves as the consolidated cookbook for using MongoDB with Claude Managed Agents (CMA), Anthropic's hosted agent runtime. Its subject is giving an agent a real database for retrieval, for graph traversal and as its system of record. The notebook covers three ways to connect MongoDB to a CMA agent and explains where the credential lives on each of those paths.